**Update Workspace Member (Claude API, beta)**

Update Workspace Member is the beta organization endpoint of the Claude API for updating a member of a workspace. It uses the POST method:

```
POST /v1/organizations/workspaces/{workspace_id}/members/{user_id}
```

The path names the workspace through `{workspace_id}` and the user through `{user_id}`. Get Workspace Member and Delete Workspace Member share this path, with the GET and DELETE methods respectively.